**Q: Jotform Sign in Claude: signature box only, or can I add more fields and control who signs when?**

You can do more than place a signature box. The Jotform Sign plugin for Claude can add signature fields, dates, initials, and other fillable fields, which are the blanks a recipient completes in the document. It can also configure three things about how the document moves: the recipients, the signing order (the sequence in which people sign), and approval workflows. A lease, for example, could carry initials and date fields alongside the signature fields, with the tenant set to sign before the landlord. These settings are customized through conversation with Claude.